**How a Terraform edit can delete a Claude Tag channel's memory**

A Slack channel's Claude Tag sessions and memory are lost for good when Terraform replaces that channel with another while deletion protection is off. The original channel is removed from Claude Tag as part of the replacement. For Claude Enterprise organizations using this beta through Anthropic's Terraform provider, the edit to avoid is repointing the `slack` argument, which carries `workspace_id` and `channel_id`, on an existing `anthropic_beta_claude_tag_slack_channel` resource.